**Q: A coworker told me Claude Code has a file checkpointing toggle in `/config`. I scrolled through looking for "fileCheckpointingEnabled" and couldn't spot it. Am I missing something?**

It's in the menu under a friendlier name. The `/config` row for `fileCheckpointingEnabled` is labeled **Rewind code (checkpoints)**. It controls whether Claude Code snapshots the files Claude edits so that `/rewind` can restore them, which is on by default. When you flip the row, Claude Code writes the `fileCheckpointingEnabled` key to your user settings, `~/.claude/settings.json`, so the toggle and the key are the same setting.